Buried in a distribution agreement is a clause on when a notice counts as delivered. The commercial lawyer at a beverage company who spots it wonders whether a generic weekend-and-holiday adjustment would override that wording.

It would not. The renewal-tracker skill, from the commercial-legal plugin in Anthropic's claude-for-legal GitHub repository, tells Claude to check the contract's own day-counting rule whenever it computes or ingests a cancel-by date. Claude is to look for "business day," "received by," "deemed received," "5:00 p.m. [local time]," or a notice-method clause.

The skill's default roll-back moves a weekend or holiday date to the prior business day. If the contract defines "business day" or specifies receipt mechanics, such as certified mail or email with read receipt, that definition controls instead. Any mismatch between the default roll-back and the contract's rule is flagged for the lawyer to see.